**Why only some laptops prompted**

Kwame supports a hospital scheduling vendor's developers, who run Claude Code with API keys. He switched on a timeout for everyone centrally, and a few colleagues got an approval prompt while most did not.

The variable is `API_FORCE_IDLE_TIMEOUT`, delivered through server-managed settings (organization-wide configuration for Claude for Teams and Enterprise). Claude Code looks at its value. A truthy value merely turns the body idle timeout on, so it takes effect without the security approval dialog:

```json
{ "env": { "API_FORCE_IDLE_TIMEOUT": "1" } }
```

Any other non-empty value shows the dialog in sessions that ask for approval.

Version can account for the split Kwame saw: before Claude Code v2.1.248, every non-empty value triggered the dialog, truthy or not. He should check whether the prompted colleagues run an older release.